**Primary working directory in Claude Code**

The primary working directory of a Claude Code session is, at first, the directory where you started Claude Code. By default, Claude has access to the files in that directory. It holds this role until the session moves to a new one, which happens, for example, when you run the `/cd` command or work in a worktree.